A code reviewer at a game studio flags one line in a level-design pipeline. After the agent finishes, the script saves every generated asset under whatever name comes back in the file listing, passing that name straight to `fs.writeFileSync`.

The reviewer is right to object. For files listed for a Claude Managed Agents session (one run of an agent), the `filename` field is untrusted and must not be used as a local path. The fix in the TypeScript SDK is to build the path from the file's `id`, inside a folder named after the session. The filename can still appear in a log line.

```typescript
const outDir = `session_files/${session.id}`;
fs.mkdirSync(outDir, { recursive: true });

const resp = await client.beta.files.download(f.id);
const outPath = `${outDir}/${f.id}`;
fs.writeFileSync(outPath, Buffer.from(await resp.arrayBuffer()));
console.log(`Saved ${f.filename} to ${outPath}`);
```

In this snippet, `f` is a downloadable entry from the beta call `client.beta.files.list`, scoped to the session with `scope_id`.